**Searching safety messages for the user's words**

A moderator tool at a fan-fiction community is supposed to show the text behind each safety item, so its developer searches the notices and case records from Anthropic for the original message and finds none.

These records are Safety Correspondence, a data category in Enterprise Frontier Safeguards (EFS, in beta). The term covers three things: Safety Cases, Safety Notices, and the Safety Case Responses your team writes. Prompts and responses are never part of it. Your team can read this category, and so can Anthropic.

For the conversation text, the tool needs Transcripts, the readable copies of prompts and responses that Anthropic writes for your team. A Safety Case carries references to its related Transcripts, so the moderator view can show the case details and follow those references to display what was said.